The default model and model access for a Claude Enterprise organization are kept on the Models page in organization settings. A member with the "Custom" role opens that page through the same admin permission that opens Groups and Roles, which is Identity & Access, at the View or Manage level. Because Manage lets a member edit roles, including their own, and so expand their own access, reserve it for trusted security and IT administrators.